**Q: Attaching a stronger Claude advisor can't hurt, right? Worst case it just sits there.**

It can cost more or score lower. With the advisor tool (beta), the executor model running the loop benefits only when it consults the advisor. In Anthropic's measurements, pairings that rarely or never consulted scored within run-to-run noise of the executor alone, or lower.

On GPQA Diamond, Claude Haiku 5.5 (`medium` effort) and Claude Sonnet 5.5 (`high`) never consulted their Claude Opus 5.5 advisor on the 198 questions, with no system prompt asking them to. They cost 12% and 25% more per question, and their scores stayed within noise. On Chartography, Opus 5.5 at `low` consulted a Claude Fable 5.1 advisor on 1 of 300 tasks and scored 61.7, 7 points below Opus 5.5 alone. Measure the consult rate on your own tasks.